**A colleague handed me a dataset I've never seen, and I've got Claude's Data plugin installed. Which command helps me size it up, and which one do I use when I just have a one-off question about the numbers?**

Start with `/explore-data`. In the Data plugin for Claude, that command profiles a dataset, reporting on its shape and its quality, which suits a first look at unfamiliar data. For the one-off question, use `/analyze`, the plugin's command for ad-hoc data questions, meaning questions that come up in the moment. The split is simple: `/explore-data` describes the dataset itself, and `/analyze` goes after a particular question that you bring to it.